The Internal use only terms, the Commercial Terms of Service, and the Service Specific Terms are examples of the agreements between Anthropic and a customer. A team preparing to handle Safety Cases through the Safety Cases API should know that its own agreement of this kind is the basis on which the offering is available, and that the offering has beta status. Its name is Enterprise Frontier Safeguards.